Two request bodies captured one turn apart may differ in several places, and only some of those differences matter to preserved thinking, the Claude API check that ties each `thinking` block's `signature` to the conversation that produced it (Claude Mythos 5.1 is one model with it). The useful comparison looks only at what the check reads and describes the change in the API's terms. A dependency-free Python 3 script that needs no credentials does this job: `prefix_diff.py`, found under `shared/preserved-thinking-migration/`.